**403 error: `GitHub access to` … `is not enabled for this session`**

A 403 that opens with `GitHub access to` and includes `is not enabled for this session` means that a Claude Code cloud session asked for a repository that isn't attached to it. GitHub API requests trigger it, and so do source archive downloads from `codeload.github.com` or `github.com/{owner}/{repo}/archive/` URLs. Being public doesn't exempt a repository's archive. The response reflects the repository scope of the GitHub proxy used in Anthropic-hosted environments, which serves API requests for attached repositories.